The `examples/` directory of the internal-comms skill, in Anthropic's anthropics/skills repository, holds four guideline files that Claude is told to load when writing internal communications:

- `examples/3p-updates.md` is for Progress/Plans/Problems team updates.
- `examples/company-newsletter.md` is for company-wide newsletters.
- `examples/faq-answers.md` is for answering frequently asked questions.
- `examples/general-comms.md` is for anything else that doesn't explicitly match one of the other three.

Each file carries specific instructions on formatting, tone and content gathering, which the skill tells Claude to follow.